On a freelance designer's desktop sit a Python file that resizes images, a long document of brand rules, two fonts and a slide template. He wants to bundle them with his instructions for Claude and needs to know where each file goes.

Anthropic's "Complete Guide to Building Skills for Claude" describes a skill as a folder with a required SKILL.md instruction file and three optional directories, each with its own purpose. The scripts/ directory holds executable code (Python, Bash, etc.), so the resizing file goes there. The references/ directory holds documentation that is loaded as needed, which suits the brand rules. The assets/ directory holds templates, fonts and icons used in output, so it takes the fonts and the slide template. None of the three directories is required, and he includes only those he has material for.